An ordinary `client.messages().create(params).await?` in the beta Anthropic Rust SDK yields the message. To see the status and the headers that came back from the Claude API along with that body, insert one more method into the chain, `with_response()`:

```rust
let response = client.messages().create(params).with_response().await?;
println!("{:?}", response.headers());
println!("{}", response.status());
println!("{}", response.into_body().text());
```

The headers come from `response.headers()`, the status from `response.status()`, and `response.into_body()` hands over the body so that you can keep working with the message.